Claude 3.5 Sonnet, the judge in the recorded end-to-end evaluation of the July 2024 Claude Cookbook guide "Retrieval augmented generation", marked a Generated Answer (the RAG pipeline's output) incorrect in three kinds of cases. The answer missed key points of the Correct Answer (the reference), it addressed a different topic, or it gave wrong figures. One answer named accuracy, cost and speed, the right metric categories, yet failed: it claimed 92%, $0.03 and 50ms, while the reference gave 89.01%, $0.0004 per request and a 95th percentile response time of 1.61 seconds.